Claude Tag's payer-policy outputs at Medallion get checked downstream. Medallion's systems use these policies to take actions, and those actions are audited and validated on their own. Anthropic's September 14, 2026 article "How healthcare organizations use Claude Tag" reports this check alongside expert review. Claude Tag is the beta product that brings Claude into Slack, where it answers Medallion engineers' questions about payer rules.